After adding a rule for two weather feeds, a drone survey company's engineer expected it to cover any request to either host and was surprised that one call fell outside it. The rule is a domain entry in the Claude Tag API (beta, Claude Enterprise organizations only):

```json
{
  "match": {
    "hosts": ["wind.example.com", "rain.example.com"],
    "ports": [443],
    "methods": ["GET"],
    "path_patterns": ["^/forecast/"]
  },
  "action": {"type": "allow"}
}
```

An entry matches only when the request fits all four lists: `hosts`, `ports`, `methods` and `path_patterns`. Within a single list, one fitting item is enough. A `GET` to `rain.example.com` on port 443 for `/forecast/today` matches, because each list has an item that fits. The missed call asked `wind.example.com` for `/history/march`, which satisfies three lists and fails the fourth. Adding `^/history/` to `path_patterns` brings it in, for both hosts.